Noisy protein signal in a totalVI analysis of CITE-seq data points to background that was never removed, and the remedy is the denoised output of the model's `get_normalized_expression` method. Batch effects that remain have a different explanation: no `batch_key` was supplied, so the batch column should be specified, as in `batch_key="batch"`. Both diagnoses appear in the troubleshooting table of the totalVI reference, which belongs to the scvi-tools skill in Anthropic's Bio-Research plugin (anthropics/knowledge-work-plugins).